Nothing in a hotel group's Google Cloud Storage bucket seems to survive much past four weeks. The bucket receives data from the workspace behind a Claude concierge bot, and a developer is about to stretch the expiry setting to 90 days to match the group's other buckets.

The four-week pattern is intended. When a Google Cloud Storage bucket serves as customer-owned storage for Enterprise Frontier Safeguards (EFS), which is in beta on Claude Platform, the bucket's own lifecycle rules do the deleting. They remove each object of Sealed Safety Data, the data that an EFS workspace sends to its storage, after that object is 28 days old.

Those lifecycle rules must not be changed, whether to lengthen or to shorten the period. The developer should drop the planned edit and exclude this bucket from any shared template that overwrites lifecycle settings.